**Q: So with only written specs and no drawing, I can't get a firm quote out of a claude-for-manufacturing geometry estimate, right?**

Right. Text specifications with no drawing put the line on geometry path `A`, and a path A estimate supports a ROM (rough order of magnitude) figure only, never a firm quote.

The model is still built, using the same calls as path C2, the drawing-based path. On path A every dimension and tolerance is marked `from_text`. The estimate's `origin` field is `built_from_text` for a built model, or `hand_entered` when an estimator types the estimate.